**Telling the Claude API that a string of data is a PDF**

Once a PDF has been encoded into a base64 string, a Claude API request has to say how the data is encoded and what kind of file it is. The value `"base64"` names the encoding, `"application/pdf"` goes in `media_type`, and the string itself goes in `data`. Those three fields form the `source` object, which sits inside a content block of type `"document"`. The whole structure is the PDF document block, shown here in Python:

```python
{
    "type": "document",
    "source": {
        "type": "base64",
        "media_type": "application/pdf",
        "data": base64_string
    }
}
```